# Decision guide: text that does not fit a slide (Anthropic's pptx skill)

The pptx skill in the anthropics/skills GitHub repository instructs Claude on building and editing PowerPoint decks. It forbids shipping text that overflows its shape. During visual QA, when slides are converted to images and each is inspected, overflowing or cut-off text is checked first, because the skill considers it the most common defect and one that is always visible to the user. The questions below lead to the fix.

**Can the preview be trusted for this font?** The QA renderer, LibreOffice, substitutes fonts it lacks, and some substitutes have different widths. For such a font the preview is approximate, and the skill says to trust the ~10% slack left in the container rather than the apparent fit.

**Is this an existing deck or template?** If so, match the sizes that it already uses.

**Is this a new deck with text above the minimum size?** Reducing the font size is allowed, as are splitting the content across slides and enlarging the container. The floor is 14pt for body text and 10pt for captions. Titles need to stay at 36pt or larger so that they contrast with 14-16pt body text.

**Has the text reached the floor?** Shrinking stops there. Cut words, enlarge the container or split the slide.

**Will a larger container still respect the spacing rules?** Margins stay at 0.5" minimum, and content blocks sit 0.3-0.5" apart. The deck uses either 0.3" or 0.5" gaps consistently rather than a random mix, and it leaves breathing room instead of filling every inch.

After rewriting, confirm the other text rules: paragraphs and lists are left-aligned, only titles are centered, and no slide title ends with a period.